The same Claude feature may work fully on one provider, run as a beta on another and be missing on a third. Message threads illustrate the spread: they are a beta on the first-party Claude API, Claude Platform on AWS and Microsoft Foundry, while Amazon Bedrock and Google Cloud Vertex AI don't support them. Besides GA, beta and not supported, a status can be unconfirmed when support hasn't been checked in either direction. This per-provider status across the five platforms is Claude Platform's feature availability.